**I assumed decisions made through the API were silent, but a member thanked me for an approval I'd scripted in Python. How did he find out, and do denials work the same way?**

Anthropic emailed him. By default, a Claude Enterprise member gets an email when their spend limit increase request is approved or denied, and that includes decisions made with the Spend Limits API. Both Python SDK methods take `suppress_notification=True` to skip the email, which suits setups where your own system tells the member:

```python
import anthropic

client = anthropic.Anthropic()
requests = client.beta.organization.spend_limits.increase_requests

# Use one or the other for a given request
requests.approve("slir_01AbCdEfGhIjKlMnOpQrSt", amount="60000", suppress_notification=True)
requests.deny("slir_01AbCdEfGhIjKlMnOpQrSt", suppress_notification=True)
```

Omit the argument whenever you want Anthropic's email sent. Either method needs an Enterprise Admin API key with `write:spend_limits`.